**Checklist for a custom Allotrope parser**

The instrument-data-to-allotrope skill, from the bio-research plugin in Anthropic's knowledge-work-plugins repository, sets rules for writing a custom parser that outputs Allotrope Simple Model (ASM) data.

**Before writing any parser.** The skill tells Claude to always do these four things:

1. Check whether the allotropy library supports the instrument, and use its native parser if one is available.
2. Find a reference ASM file, either in `references/examples/` or by asking the user.
3. Review the instrument-specific guide in `references/instrument_guides/`.
4. Validate against the reference by running `validate_asm.py --reference <file>`.

**While reviewing the output.** These questions come from the mistakes that the skill lists as common:

- Is the manifest a URL string? It should not be an object.
- Are detection types capitalized? The correct form is "Absorbance", not "absorbance".
- Does emission use "detector wavelength setting"? The name "emission wavelength setting" is a mistake.
- Are measurements grouped by well or sample location? They should not all sit in one document.
- Were all device settings extracted for each measurement? Otherwise procedure metadata is missing.

**Where to look things up.** The skill's `references/` folder has `field_classification_guide.md` for deciding where different field types go, and `asm_schema_overview.md` for ASM structure and for the schema URLs used with `jsonschema` when schemas are available. The full instrument list with Vendor enums is in `supported_instruments.md`, and `flattening_guide.md` describes how flattening works.